**`IZoomVideoSDKCmdChannel` (Zoom Video SDK for Linux)**

`IZoomVideoSDKCmdChannel` is the Command Channel, one of the Level 2 feature helpers, returned by `getCmdChannel()` on the SDK object. According to the singleton-hierarchy guide in the partner-built Zoom plugin (anthropics/knowledge-work-plugins), it carries custom command messages between participants. `sendCommand(user, data)` sends a command to a given user. On the receiving side, implement `onCommandReceived()` in the delegate, the object that handles SDK callbacks.

```cpp
IZoomVideoSDKCmdChannel* cmd = video_sdk_obj->getCmdChannel();

// Send command to user
cmd->sendCommand(user, "custom-command-data");
```